**Routers, rollbacks and fallbacks: history handling for Claude Sonnet 5.6**

Routers, rollbacks and fallbacks all move a conversation from one model to another. When Claude Sonnet 5.6 is the model being left or the model being entered, the application should go on sending the full history. The API sorts out the thinking blocks, which hold earlier reasoning: those that the target model can't read are dropped and not billed. Should the conversation return to Claude Sonnet 5.6 afterward, that model reads its own blocks again.